A quality technician adds up the good parts, the scrapped parts and the reworked parts from last night's shift, and the sum doesn't match the total that the plant recorded. She asks whether the morning report should just pick one of the two numbers and move on.

The `daily-production-report` skill in the Claude for Manufacturing plugin checks this before reporting OEE (Availability × Performance × Quality). According to its OEE reference, total count should equal good plus scrap plus rework. When it doesn't, two data sources disagree, and the skill tells Claude to report the discrepancy.

Total count appears in two of the three component formulas, so the mismatch touches both:

```
Performance = (ideal cycle time × total count) / run time
Quality = good count / total count
```